telegram-bot-publishing is a component of MakeBox Telegram Bot MCP, the Claude marketplace plugin made by MakeBox AI. It sets up and manages a Telegram bot through MakeBox. Its listed work has four parts: connecting the workspace, inspecting the allowed destinations, preparing drafts, and publishing. The last step carries a condition, since telegram-bot-publishing publishes only after the owner has given approval.